**How to find the endpoints for sending email with the Zoom Mail API**

These steps follow the Mail reference in the partner-built Zoom plugin for Claude, published in Anthropic's knowledge-work-plugins repository.

1. Start from the base URL. Every path below is relative to `https://api.zoom.us/v2`. The canonical definitions are in the OpenAPI JSON at `https://developers.zoom.us/api-hub/mail/methods/endpoints.json`.

2. Confirm scopes before writing code. The reference notes that scope names are defined per operation and are frequently granular, so look up the exact scopes on each operation's page in the Zoom API Hub.

3. For a draft workflow, use the Drafts operations, shown here with their operation IDs:

```
POST /emails/mailboxes/{email}/drafts            create_draft_email
PUT  /emails/mailboxes/{email}/drafts/{draftId}  update_draft_email
POST /emails/mailboxes/{email}/drafts/send       send_draft_email
```

The send path has no `{draftId}` segment. To review drafts, GET `/emails/mailboxes/{email}/drafts` lists them (`list_draft_emails`), and GET `/emails/mailboxes/{email}/drafts/{draftId}` fetches one (`get_draft_email`). DELETE on that single-draft path removes it (`delete_draft_email`).

4. For the Messages route, keep creating and sending apart, because they are separate endpoints:

```
POST /emails/mailboxes/{email}/messages       create_email
POST /emails/mailboxes/{email}/messages/send  send_email
```

The first is summarized as "Create a new email" and the second as "Send out an email".

5. List what the mailbox holds with GET `/emails/mailboxes/{email}/messages`, whose operation ID is `list_emails`.